# Questions about GitHub access with Claude Code's self-hosted Agent Proxy

The self-hosted Agent Proxy is in public beta. These answers concern sessions on self-hosted runners that use it.

**Does the git access that claude.ai sets up for a session still work?**
Yes, for github.com. It is called Anthropic-managed git, and it works on runners that meet the requirements for the Anthropic git proxy. Anyone who blocks GitHub hosts should read the next answer before relying on it.

**If Claude Tag bundle rules or a request hook block GitHub hosts, is GitHub out of reach?**
Not entirely, because some access can continue through Anthropic. More of it can remain on a runner that has Anthropic-managed git or that registers directly with Anthropic, including calls to the built-in GitHub tools prefixed `mcp__github__`.

**Can the runner push results itself?**
A push to your git host triggered by `--push-outcome-on-release`, or made in a lifecycle hook, bypasses the proxy, and the runner egress rule blocks it. The session should do the pushing.

**Could a session use a saved GitHub credential to delete a repository?**
On github.com's REST API the proxy refuses known requests of that kind. It also refuses known requests that delete an organization, fetch a token or secret, or grant lasting access by adding a key or a person or by transferring a repository. For other hosts, the limits are your rules and the token's permissions.

**Is branch protection covered by those refusals?**
No. Changes to branch protection, settings and webhooks are forwarded to github.com with the saved credential. Keep the token's permissions to the minimum required, and enforce anything more with a request hook.